`memory_store.deleted` is the Claude Managed Agents webhook type that fires when a memory store is deleted, including a store that was already archived. The deletion cascades to the store's memories and memory versions without per-memory events, so this single event is the signal. No object is left to fetch afterward, and a handler treats the event as final.